**Unreadable or oversized files rule out `contained`**

Suppose a Plugin version includes a skill whose frontmatter the server could not read, or a command whose text went past a size limit. If that file could have affected the classification, the Claude Enterprise Plugins API does not label the version `contained`. The result is `null` or `privileged`, or `remote` where another declaration in the version already qualifies it as `remote`. The same rule covers any other Markdown file that could change the outcome. The classification is reported in the `reach` field of the `BetaPlugin` object.